**Three tab mistakes that can travel all the way to the API**

Reusing an ID for two tabs, reporting a number of tabs that breaks the rules, or failing to have one tab active can each get past Claude's Python and TypeScript SDKs. The first two are never examined there, and the third is not always examined. The Claude API is where such errors surface, as a rejection. The item being rejected is the state report of the beta browser toolset, which the developer's code provides.